**How many encryption keys are we talking about if a workspace has both a customer-managed key and our own EFS bucket?**

Two. With Enterprise Frontier Safeguards (EFS, in beta), your customer-owned Google Cloud Storage bucket has its own encryption key. A customer-managed key attached to the Claude workspace is a separate thing, and it should be a different key from the bucket's, so don't point both at one key.

Choose the workspace key carefully before you attach it. Attaching a customer-managed key to the workspace is permanent, so you can't treat it as a temporary setting and undo it afterward.